**Support reply: a rejected budget in a Go service**

> We call Claude Managed Agents (beta) from Go and want to cap each session at $25. Setting the amount to `"25.00"` was rejected. What should we send?

Send `"2500"`. A session budget, the hard spend ceiling that you attach when creating a session, is expressed in US cents. That makes `"500"` a $5 cap and `"125"` a $1.25 cap. Dropping the decimals and sending `"25"` would be accepted, but it would cap the session at 25 cents.

The amount must be a string of a whole number greater than zero, with no leading zeros and no decimal point. It is a string so that the cap never passes through float rounding.

Go and C# capitalize the budget fields, and Java and PHP use camel case for the multi-word ones:

| API name | Go and C# | Java and PHP |
|---|---|---|
| `max_list_cost` | `MaxListCost` | `maxListCost` |
| `list_cost` | `ListCost` | `listCost` |
| `stop_reason` | `StopReason` | `stopReason` |

In Go and C#, `budget`, `type`, `amount` and `currency` appear as `Budget`, `Type`, `Amount` and `Currency`. Your service therefore sets `Amount` to `"2500"` and `Currency` to `USD` inside `MaxListCost`, with `Type` set to `"limit"`.

If you worked around the error by creating sessions with no `Budget`, those sessions cannot be capped now, because adding a budget to an existing unbudgeted session returns a 400 error. Sessions that were created with the wrong cap can be corrected, since an existing cap can be changed or removed at any time. A new cap must be strictly greater than the list cost that the session has already consumed.